**Can I drop the temp-file step when uploading a `String`?**

*Right now I write my text to a temporary file, upload it to the Claude API and delete it, because I thought the Anthropic Java SDK only read from disk.*

You can remove that step, since the SDK uploads from bytes in memory. Convert the text to bytes, wrap them in a `ByteArrayInputStream` and pass that stream as the value of a `MultipartField`, the class that the SDK uses for file arguments. Set a filename and a content type on the same builder:

```java
FileUploadParams params = FileUploadParams.builder()
    .file(
        MultipartField.<InputStream>builder()
            .value(new ByteArrayInputStream("content".getBytes()))
            .filename("document.txt")
            .contentType("text/plain")
            .build()
    )
    .build();

FileMetadata fileMetadata = client.files().upload(params);
```

Replace `"content"` with your own string.